**Which files should I gather before running the ai-governance-legal setup interview?**

The cold-start-interview skill in the ai-governance-legal plugin, from Anthropic's claude-for-legal repository, asks for what it calls seed documents, the existing materials it learns your positions from. They are your AI or acceptable use policy, supplied as a URL or a file; a prior impact assessment; your key vendor AI agreements; and a model inventory or an allowlist/blocklist, if those exist at your company. The skill tells Claude to read every one that you provide.